The infrastructure script for a document-translation service on Claude Platform on AWS sets up the company's own encryption key in three planned steps: register the key, run a check that it works, then connect it to a workspace. The developer can't find a call for the middle step.

None exists. Claude Platform on AWS supports the external-key endpoints for CMEK (customer-managed encryption keys), but it has no external-key validate endpoint. A key is validated when it is attached to a workspace. The script shrinks to two steps, register and attach, and validation happens during the second.

These requests go through Amazon's gateway, signed with AWS credentials. For a one-time setup the developer can skip scripting, because keys on this platform can also be registered and attached in the Claude Console.